Shoppers can keep typing while a grocery-ordering agent looks up prices. On Claude Opus 5.6, the app forwarded those late messages in a `role: "system"` message placed after the tool results. A cheaper test build on Claude Haiku 5.5 now sometimes finishes the order without the oat milk the shopper added.

The cause lies in how two models are trained. Claude Sonnet 5.5 and Claude Haiku 5.5 resist prompt injection, meaning instructions smuggled in through tool results. They might treat a system message that comes right after a tool result as untrusted text and ignore it. A mid-conversation system message in that position is therefore an unreliable carrier for the user's words on these two models.

In the Claude Messages API, the shopper's request should instead go into the same `user` message as the results, as a `text` block after the last `tool_result`, for example `{"type": "text", "text": "Add a carton of oat milk."}`.